For a developer who wants an MCP server listed in the directory, Anthropic's recommendation is a remote server, according to the build-mcpb skill of the mcp-server-dev plugin. A bundled local server, installed as one file with its runtime included, comes second as a way of distributing an MCP server. The skill says this about its own subject, labelling MCPB the secondary path near the top of its instructions.